**Can the slowest-call figures be trusted on a long run?**

Wen plans to call a translation-glossary MCP server nonstop for hours. An earlier script of hers stored every timing and ran out of memory, and she distrusts tools that only estimate.

The MCP Inspector's load test keeps memory bounded however long the run lasts. It reports `p50`, `p90`, `p95`, `p99` and `p999` (the 99.9th percentile), calculated by nearest rank. The first 10,000 latencies of each kind, successful and failed, are kept exactly, so a short run's percentiles are exact. Later latencies fold into a histogram whose percentiles are within 1% of the exact value. `min`, `max` and `mean` are always exact.

```bash
mcp-inspector --cli <server> --method tools/call --tool-name search \
  --tool-arg query=mcp --load --load-duration 7200
```

If Wen's run passes 10,000 successes, she treats their `p99` as accurate to within 1%.